**`build_vector_pipeline`**

`build_vector_pipeline` is the Python vector search builder in the Claude Cookbook's MongoDB Atlas recipe for Claude Managed Agents. It emits a `$vectorSearch` stage over the `embedding` field, followed by a `$project` stage from the helper `_project_stage()`. Unless `candidates` is given, `numCandidates` is `max(50, limit * 10)`. The status filter defaults to the config constant `DECIDED_STATUSES`, so results are decided cases.

```python
def build_vector_pipeline(
    qvec, *, limit, candidates=None, vector_index=VECTOR_INDEX_NAME, status_in=DECIDED_STATUSES
) -> list[dict]:
    return [
        {
            "$vectorSearch": {
                "index": vector_index,
                "path": "embedding",
                "queryVector": qvec,
                "numCandidates": candidates or max(50, limit * 10),
                "limit": limit,
                "filter": {"status": {"$in": list(status_in)}},
            }
        },
        _project_stage(),
    ]
```